# Questions and answers: the Claude API's Remove Federation Rule Workspace call

**Where does the credential for this call come from?**
The Claude API's federation rule workspace endpoints, which add, list and remove workspaces, all need an OAuth access token scoped to `org:admin`. That token comes either from running `ant auth login --scope org:admin` or from a workload identity federation rule.

**Can an Admin API key be used in its place?**
No. Admin API keys are not accepted by the add, list or remove endpoint.

**What comes back after a removal?**
A call to `DELETE /v1/organizations/federation_rules/{federation_rule_id}/workspaces/{workspace_id}` returns an object named `WorkspaceRemoveResponse`. Its fields are `type`, `federation_rule_id` and `workspace_id`.

**What value does `type` have?**
It is `"federation_rule_workspace_deleted"`, and that string is the field's default.

**What do the two ID fields contain?**
Each one is a string holding a tagged ID. In `federation_rule_id`, the tagged ID belongs to the federation rule. In `workspace_id`, it belongs to the workspace named in the delete request, which is the workspace given as `{workspace_id}` at the end of the path.

**What is the effect of repeating a removal?**
Removal is idempotent. An idempotent operation leaves the same result whether it is performed once or several times, so deleting the same workspace from the same federation rule again has the same effect as the first deletion.